A head of IT at a logistics company has a rule: her team doesn't build internal processes on beta features. Months ago she noticed that Claude Enterprise could let admins control, by program, how much each employee spends, but it carried a beta label, so she shelved the idea. Now she wants to know whether that has changed.

It has. Spend limits in the Claude Enterprise Admin API were previously in public beta and are now generally available. A spend limit caps how much a member of the organization can spend. Through the Admin API, Claude Enterprise admins can set these limits for members, and they can approve or deny requests from members who want a higher one. To begin, the organization's Primary Owner creates an Admin API key with the spend limits scopes.